**Pre-merge checklist: adding a "tokens cleared" metric to a Claude integration in C#**

Use this list when a change to an Anthropic C# SDK project turns on context management (beta) and records how much input it removed. Context management covers context editing and compaction, both requested as edits on the message request.

- [ ] **The file compiles without CS0104.** That ambiguous-reference error appears when `Anthropic.Models.Messages` and `Anthropic.Models.Beta.Messages` are both imported, because the unprefixed names clash (package 13.1.0). Keeping only the beta import is the safest remedy.
- [ ] **Edits are declared in the right place.** The beta `MessageCreateParams` has a `ContextManagement` property, its value is a `BetaContextManagementConfig`, and that object carries the `Edits` list.
- [ ] **Compaction has both halves.** The edit `new BetaCompact20260112Edit()` travels with `Betas = ["compact-2026-01-12"]`, and the request is sent by `client.Beta.Messages.Create`.
- [ ] **The metric reads the metadata field.** Cleared-token counts are separate from the content blocks. They sit on `BetaMessage.ContextManagement`.
- [ ] **The nullable field is guarded.** `ContextManagement` on the response may be null, so the code checks it before touching `AppliedEdits`.
- [ ] **Each applied edit is reported.** `ClearedInputTokens` is a per-entry value.

The request half under review should contain:

```csharp
Betas = ["compact-2026-01-12"],
ContextManagement = new BetaContextManagementConfig
{
    Edits = [new BetaCompact20260112Edit()],
},
```

The response half, where `resp` is the returned `BetaMessage`, should look like this:

```csharp
if (resp.ContextManagement is { } ctx)
{
    foreach (var edit in ctx.AppliedEdits)
        Console.WriteLine($"edit removed {edit.ClearedInputTokens} input tokens");
}
```